**One app, plain requests plus agent sessions, on the Claude API**

*Half of my backend sends ordinary Messages API calls and the other half runs Managed Agents sessions, all through the Claude API. I'd love to see latency for both in our existing observability tool. Is only one of those covered?*

Both halves are covered. The Claude API has OpenTelemetry tracing available for the Messages API and for Managed Agents, and the model you pick doesn't change that: all models are supported for each. OpenTelemetry is a vendor-neutral standard that most observability platforms support, so the traces can go to the tool you already run. Each span records one step, such as a model request or a tool use, and you can use them to track latency and token spend or to debug slow requests.